Gareth is updating his kitchen. Quotes sit in his email, measurements in a notebook, and design ideas in half a dozen unrelated Claude chats. He assumes that dedicated workspaces in Claude are meant for office teams and not for something like this.

A Claude project, a self-contained workspace with its own chats, knowledge base and instructions, suits a home renovation well. Gareth can centralize the information there, get help with design ideas and budget calculations, and keep track of decisions and communications. Projects cover a wide range of other uses too: managing a new product from ideation to launch, such as an eco-friendly water bottle; creating content consistently across platforms; designing an educational course and improving it iteratively; and tracking, analyzing and planning personal finances. In each case the project keeps related information in one place for Claude to work with.